Marguerite is integrating a shipping carrier's API and has been pasting paragraphs from the carrier's website into her local Claude Code session in the Claude Desktop app. She would like Claude to look at the pages itself.

In the Code tab's Browser pane, Desktop's built-in tabbed browser, Claude can read and interact with external pages using the same tools it uses to verify your app. Two additional safety checks apply to external pages. First, when auto mode is available for the session, its safety classifiers review Claude's write actions, such as typing. Second, a permission card can ask you to approve a new site before Claude uses it.

Marguerite can ask Claude to consult the carrier's site and approve it if a card appears. This wouldn't work in an SSH session, where Claude doesn't have the Browser pane's tools.